**Four assumptions about Delete project, corrected**

Each item concerns Delete project in the Compliance API, applied to a claude.ai project in the new projects experience. The endpoint is limited to Claude Enterprise organizations and needs a Compliance Access Key that has `delete:compliance_user_data` along with `read:compliance_user_data`.

**Assumption: no session can stand in the way of the delete.**
A running session does stop when its project is deleted, but certain sessions block the call altogether. In that case the response is 409 Conflict and nothing is deleted. The session of a thread connected to the owner's computer is one example.

**Assumption: a project of any size can be deleted.**
Above 5,000 sessions, a project can be refused with the same 409 Conflict, and none of its content is deleted by that call.

**Assumption: whatever the sessions produced disappears with the project.**
Output that left the project is not removed. Artifacts published by the sessions are still there afterward. Files on users' computers and on self-hosted runners, where sessions left them, also remain.

**Assumption: an attached file exists only once.**
Attaching a file to a message in a project gives the project its own copy. Two operations remove that copy: Delete file, given the file's current ID, and Delete project. Either one can leave the user's original upload in place.

The first two corrections describe calls that delete nothing, and the last two describe content that can be left after a call that succeeds. Classic projects have a different 409 rule: they cannot be deleted while chats remain attached.